**Who enforces permissions on custom tools?**

*If I put a permission policy on one of my custom tools in Claude Managed Agents, can my handler just execute whatever calls show up?*

No. Permission policies in Claude Managed Agents (beta) do cover custom tools, alongside the agent toolset and MCP toolsets. The difference is where execution happens: your application runs custom tools itself. That makes your code responsible for checking each call's permission outcome before it runs the call. This matters with the `auto` policy, for instance, where the server may allow a call, deny it, or ask for your approval. A handler that executes every call without looking at the outcome could run a call that was denied or that still awaits approval.